**Q: Our `anthropic-messages` gateway won't accept web tools. What do I change in self-hosted Claude Managed Agents when upgrading from 0.16.0, and will every affected agent throw an error so I can spot them?**

Remove every `web_tools` setting. With a model gateway of that type rejecting web tools, model calls from the new release can otherwise fail after an upgrade from 0.16.0 or earlier.

Errors won't reveal all the affected agents, because there are two outcomes once the settings are gone. An agent that names a web tool and leaves it on is refused by your server. Any other agent simply loses the web tools, and no error is raised. To find that second group, review your agent definitions for ones that depend on web tools.